One helper can serve every server-tool query in a Python application if it accepts the client, the question and the tool list as arguments. It should build the first user message, start with an empty container ID, repeat the Claude Messages API call with unchanged tools while the turn stays paused (`pause_turn`), and stop at a request cap. `handle_server_tool_conversation` does this with a default cap of five. It is not meant for requests that enable the Resumable Messages beta.

```python
tools = [{"type": "code_execution_20250825", "name": "code_execution"}]


def handle_server_tool_conversation(client, user_query, tools, max_requests=5):
    messages = [{"role": "user", "content": user_query}]
    container_id = None
    for _ in range(max_requests):
        response = client.messages.create(
            model="claude-opus-5-6",
            max_tokens=4096,
            messages=messages,
            tools=tools,
            container=container_id,
        )
        if response.stop_reason != "pause_turn":
            return response
        messages.append({"role": "assistant", "content": response.content})
        if response.container:
            container_id = response.container.id
    return response
```